**We run our own database and mail server to save money and we have no security staff. Isn't self-hosting the sensible choice for a small company?**

Anthropic argues the opposite for organizations without a security team. Its article "Preparing your security program for AI-accelerated offense" advises preferring managed services over self-hosting. When a provider that has a security team runs your database, authentication and email, the burden of patching those systems shifts to that provider. On the money question, Anthropic's claim is that the cost of a managed service like this is almost always lower than the cost of one incident.